**Our Agent Platform gateway serves most models from us-east5, but one lives in Europe. Claude Code's `CLOUD_ML_REGION` only names one region, so am I stuck?**

You aren't. The per-model region overrides for Google Cloud's Agent Platform keep working when Claude Code connects through an LLM gateway, which is your organization's proxy to the provider. Leave `CLOUD_ML_REGION` on the main region, then set the matching `VERTEX_REGION_CLAUDE_*` variable for each model the gateway serves from somewhere else:

```bash
export CLOUD_ML_REGION=us-east5
export VERTEX_REGION_CLAUDE_4_6_SONNET=europe-west1
```

Each model that differs from `CLOUD_ML_REGION` needs its own variable. Claude Code's environment variables reference has the exact name for each one.